**Filling in a form in a desktop application**

Some tasks can only be done through a graphical interface, such as entering records into a desktop program. For Claude to handle one, it has to look at the screen and then operate the mouse and keyboard, and the Claude API feature for that is called computer use. Plan the infrastructure first: the feature requires a sandbox, so provision a container or a virtual machine dedicated to the job and grant it minimal privileges.